**Work items that stand for sessions in self-hosted Claude API environments**

Some work items represent a session that has to be executed in a self-hosted environment. The work data for such an item marks itself with `type: "session"` and identifies the session through an `id` string that looks like `session_...`. In the Claude API's beta Environments reference, the resource type carrying these two fields is called `BetaSessionWorkData`, described as the work data for session work items.